The Taokeh connector, which links Claude to one company in the Taokeh accounting software for Malaysian small businesses, sends bank statement lines to a review queue. In that queue a person confirms each line. This matches the connector's general rule that Claude files items for human review and nothing posts by itself.